**Outputs of orchestrate_reprice.py**

`orchestrate_reprice.py`, the orchestrator in the TRES Finance plugin's tres-asc845-swap-reprice-skill for Claude Code, prints a preview to stdout and writes two files. `reprice_plan.json` contains the full plan with the adjustment for each transaction. `reprice_mutations.json` contains ready-to-execute variables for `setManualFiatValue`. A second script, `reprice_swaps.py`, holds the canonical implementation of the repricing logic and can be run on its own for lower-level repricing without orchestration.